Gabriel's main instruction file for a Claude Code plugin skill has grown to several thousand words. It now holds an API listing, an upgrade walkthrough and pages of patterns. He suspects it is too long but doesn't want to lose anything.

The skill-development skill in the plugin-dev plugin says to keep SKILL.md lean, with a target of 1,500-2,000 words for the body. Detailed content moves into references/, whose files load into context only as needed. The suggested destinations are:

- Detailed patterns go to `references/patterns.md`.
- Advanced techniques go to `references/advanced.md`.
- Migration guides go to `references/migration.md`.
- API references go to `references/api-reference.md`.

Gabriel's API listing, upgrade walkthrough and patterns each have a matching file, so he can shorten the body without deleting the material.